**Q: Two repos mounted in one Managed Agents session. One GitHub credential for both, or what?**

Credentials for repo mounts are supplied per mount. In Claude Managed Agents, every `github_repository` resource takes its own `authorization_token`, so a session that mounts two repositories sets that field on each of them, alongside the repo URL and the optional `mount_path` and `checkout`.

Keep this separate from MCP authentication. If the agent also declares the GitHub MCP server, which it needs in order to open pull requests, that server gets its credential through a vault with `vaults.credentials.create()`. Before creating the session, check that both mounts have their token and that each MCP server has its credential.